A transit agency's rider-alert writer runs on Claude, and its developer improves the prompt by feel. She changes a sentence, reads five outputs and keeps the edit if they seem better. She suspects that some edits made things worse.

She has since run `/claude-api build-eval`, which left her with a reviewed input set, a validated grading method, a runnable script and a baseline score. Her reason for wanting the eval was to push that score up, and the workflow for that is:

```
/claude-api hillclimb
```

Hill-climbing means working to improve the app against the eval, with the baseline as the starting point. The eval's results already sit in `.claude/hillclimb/<flow>/`, where `<flow>` names the evaluated flow. Had her aim been lower spend or faster replies at steady quality, `/claude-api cost-optimize` or `/claude-api latency-optimize` would fit instead.